**Q: I read that changing models breaks caching in Claude Code, so I've concluded I should pick one model and effort level and never touch them. Correct?**

That goes further than necessary. Using `/model` or `/effort` does invalidate the prompt cache, the saved state that keeps re-sending earlier turns cheap, so the conversation gets processed again at full price on the next turn. Lydia Hallie's article "Maximizing the value of your Claude Code sessions" says this does not mean you should never switch. Its point is about timing. The cheap moments are the start of a session and right after a `/clear`. The expensive moment is the middle of a long conversation.